Check 7 of the code-modernization plugin's modernize-preflight command, which looks for `Edit` deny rules protecting `legacy/`, ends in ✅ or ⚠️, never ❌, and changes no command's verdict. On ⚠️ (no rule found, or a symlink target not covered) it prints a snippet for the project's `.claude/settings.json`, adding `Edit(//<real path of the target>/**)` for a symlink:

```json
{ "permissions": { "deny": ["Edit(/legacy/**)"] } }
```

On ✅ with a bare `Edit` deny, it notes that `analysis/` and `modernized/`, where commands write, are blocked too. It quotes only the file and the rule, because user settings can hold credentials.